Developers keep messaging Ingrid, who staffs the internal help desk, that their Claude Code sessions on company runners are failing. Her test so far is pinging the proxy server from her laptop.

The self-hosted Agent Proxy has three health checks, and they are where troubleshooting starts when the proxy, a runner, or a session fails. They are run on the proxy's machine as the proxy's account:

- **Readiness:** `curl http://127.0.0.1:8081/readyz` answers 200 once Anthropic has accepted a heartbeat from the proxy.
- **Doctor:** `claude self-hosted-agent-proxy doctor`, run by the full path of the proxy account's `claude`.
- **Traffic:** `agent_proxy_forward_complete` lines in the proxy's log mark requests that it read and finished forwarding.

After these checks, Ingrid looks up the exact text of the error that was reported.